**Worked example: moving a three-host Docker Compose MCP tunnel to a new CA**

A team runs a Claude Enterprise MCP tunnel on Docker Compose, with a first host and two added hosts. The install served requests until its stored certificate authority (CA) was lost. An Owner noticed this when a CA added by setup appeared under **Certificates** on the tunnel's page in claude.ai. The tunnel isn't a research preview tunnel; one that is would need release 3.0.0 or later for this repair.

The operator logs in to the first host, which has OpenSSL 3, and changes to the deployment directory. She tests whether the stored CA signed the stored server certificate:

```bash
sudo openssl verify -no-CApath -no-CAstore -CAfile data/ca.crt data/tls.crt
```

It prints `OK`, so she continues. Now she needs evidence that the proxy picked up the certificate:

```bash
docker compose logs --since 1h mcp-proxy
```

The first run has no reload line dated after setup. She repeats the command, and a minute later `TLS certificate reloaded` appears with a time later than the setup run. Had 2 minutes passed without that line, she would have created the proxy and tunnel client containers again.

The two added hosts also need the new certificate, so she copies it to each of them. She prints the CA fingerprint, and the Owner confirms that it matches the CA that setup added. With both added hosts holding the new server certificate, she tests the tunnel with a tool call.